Eighteen models accept a `compact_20260112` edit in Messages API calls made directly to the Claude API. Six are Opus versions (4.6, 4.7, 4.8, 5, 5.5, 5.6), four are Sonnet (4.6, 5, 5.5, 5.6), four are Mythos (Preview, 5, 5.1, 5.2), three are Fable (5, 5.1, 5.2), and the last is Claude Haiku 5.5. On each, the edit turns on threshold compaction, the beta feature that summarizes earlier turns once input tokens reach a trigger.